Claude for Teachers is free for the educators and school staff of a U.S. K-12 school or district once an administrator has set the organization up. Their access covers Claude capabilities for K-12 educators, including teaching skills, state standards and the high-quality curricula beneath them, and connections to the K-12 tools that teachers already use. Anthropic offers it free to qualifying organizations through July 30, 2028.